**Old and new paging fields in the same response**

A developer on a game-localization tool lists stored script files while sending `anthropic-beta: managed-agents-2026-04-01`. She has dropped `files-api-2025-04-14`, the earlier Files API beta header, yet her old paging loop still runs and the response mixes two styles.

This is a compatibility allowance. Requests with that Managed Agents header and without `files-api-2025-04-14` receive the stable Files API shapes, with one exception on `GET /v1/files`:

- `before_id` and `after_id` are still accepted, but they cannot be combined with `page` or `ids[]`.
- The list response carries `has_more`, `first_id` and `last_id` alongside `next_page`.

Later Managed Agents beta versions receive the plain shape, `{ data, next_page }`, where `before_id` and `after_id` return a 400 error. Before adopting a later version, she rewrites her loop to send `next_page` back as `page`.